**Keep a local copy of the conversation when fallback and threads combine**

An application that relies on the Claude API to store its conversation should still be ready to send all of it in one situation. After server-side fallback, the fallback model may produce a response that pauses. Resuming then takes two things: the paused response's token and the full conversation. The cause is a rule for message threads under the Resumable Messages beta, which is that a thread doesn't store the fallback model's response.